A grocery delivery startup tags product photos and wants to show token usage before each job runs. The developer's first estimator scales with file size in kilobytes, which is the wrong input for this calculation.

Image cost on the Claude API follows pixel dimensions. Claude processes an image in patches, each a 28×28-pixel block called a visual token. The count is:

`⌈width / 28⌉ × ⌈height / 28⌉`

Each division is rounded up before multiplying. A 200x200 px thumbnail gives 8 × 8, or 64 visual tokens. A 1000x1000 px product shot gives 36 × 36, or 1,296 visual tokens. Neither size is resized on either of Claude's two resolution tiers, standard and high-resolution, so the formula applies to them directly.

Larger photos that exceed a model's long-edge limit or visual-token limit are downscaled before processing, which caps their token cost.